**Legacy CA: 1024-bit RSA, SHA-1. Usable for an MCP tunnel?**

*It's old but still in date. And if not, are the rules looser for the server cert?*

That CA fails on both counts, and the server certificate faces identical minimums. For MCP tunnels on Claude Platform (research preview), a CA certificate and a server certificate issued from your own PKI must each:

- use an RSA key of 2048 bits or larger, or an ECDSA key of P-256 or larger
- carry a signature made with SHA-256 or stronger
- be within its validity period

Being in date satisfies only the last item. Issue a new CA that meets all three, or let the tunnel's setup component generate compliant certificates automatically.